**Can our finance lead handle billing without becoming an Owner?**

*We're on Claude Enterprise and I'd rather not promote her to Owner just so she can reach billing. Is there something in between?*

Yes. Besides feature access, a custom role on a Claude Enterprise plan can carry admin permissions, each of which opens a specific administrative area, for example billing, identity, or privacy. A member who holds that role gets into the area without being made an Owner. Her role needs to be set to "Custom" for this to take effect.

For someone who needs the full set, there is also the Owner access permission, which lets a custom role grant every admin permission that an Owner has.